**If we move to Terraform for Claude Platform, must we delete what we've set up so far and recreate it from scratch?**

Starting over isn't the only route. Terraform can be used with Claude Platform resources, and that includes importing resources that already exist.

Plan the authentication before you begin, because the credentials that Terraform needs vary with the kind of resource. A credential that works for one kind of Claude Platform resource may not be the one that another kind requires. List the resource kinds that you intend to import, then confirm the required credentials for each of them and how each resource behaves under Terraform.